**Am I stuck with Claude's plugins exactly as they come, or can I make them fit my team?**

You aren't stuck with them. Plugins in Claude can be customized, and you can also build one from scratch. In Claude Cowork, where you delegate multi-step work to Claude, plugins are used for research, documents, and browser tasks.

Claude Academy has a tutorial for each route. "How to customize plugins in Claude" takes 6 minutes, and "How to build a plugin from scratch in Claude" takes 15 minutes. Choose the first if an existing plugin is your starting point, and the second if you want to create your own.